How fresh is the nonprofit information that Claude retrieves from Benevity? Claude reaches the database in real time, and the profiles of the organizations in it receive regular updates. A user on a paid Claude plan who asks about a charity's mission or programs gets that real-time access by way of the Benevity connector.